Categorizing content and surfacing it to the right people at the right time, within larger teams, is the experience that Kevin Jacyna said his company wants to continue building. For that aim, the company prizes two qualities it ascribes to Claude: nuanced understanding and reliable performance. Its platform integrated Claude Haiku 3.5 and Sonnet 4 at the time Anthropic published its case study. Jacyna is a co-founder of that company, the meeting intelligence platform Circleback.